Two founders of a patent-search tool have settled on Claude Fable 5.2 for ranking prior art. One of them asks whether an arrangement exists in which Anthropic holds on to none of the queries or answers while the tool still runs on a top-tier model.

Enterprise Frontier Safeguards (EFS) is that arrangement. It is Zero Data Retention (ZDR) for eligible organizations using Claude's most capable models, Claude Fable 5.2 among them. Anthropic doesn't retain the prompts and responses. Sealed Safety Data, meaning prompts, responses and model reasoning encrypted in Anthropic's format, goes to storage that the organization owns.

EFS is in beta. It is offered under the organization's agreement with Anthropic, such as the Internal use only terms, the Commercial Terms of Service, and the Service Specific Terms. Anthropic has to confirm that the organization is eligible before an Organization Admin can accept the terms.